Public ad libraries show which ads competitors are running, and the Adspirer Marketing Analytics plugin in the Claude marketplace uses them for competitor research. The same skill that does this research also finds wasted ad spend, for instance when someone asks where their budget is being wasted. Adspirer named the skill `adspirer-analytics-competitor-research`.